To find out which OAuth scopes a request's Zoom token lacks, an Express.js app can read the token with `req.headers.authorization?.replace('Bearer ', '')`, turn the token's space-separated scope string into an array with `tokenInfo.scope.split(' ')`, and keep any required scope absent from that array:

```javascript
const missingScopes = requiredScopes.filter(
  scope => !tokenScopes.includes(scope)
);
```

Here `tokenScopes` is the split array and `requiredScopes` is the list a route needs. The partner-built Zoom plugin for Claude packages this logic, in its Authorization Patterns reference, as the example middleware factory `requireScopes(requiredScopes)`.